**Every Monday I ask Claude Tag for the same recap. Can this be automated, or does an admin need to configure it?**

You can set it up yourself. With Claude Tag, you or anyone on the team can put a task on a schedule just by asking, and a recap every Monday morning is a typical case. A request along these lines covers it:

```
@Claude post a recap of this channel every Monday morning
```

Ongoing work like this is set up once. After that, Claude runs it on its own until you stop it. A recap built from the channel's own messages and files works before any tool has been connected.